**Q: A colleague told me the legal hold command in litigation-legal only issues new holds, and that the portfolio command just lists deadlines. Is that accurate?**

Both descriptions are too narrow. In the litigation-legal plugin (anthropics/claude-for-legal), `/litigation-legal:legal-hold` can either issue a legal hold or refresh an existing one. It drafts the hold memo, updates the log, and schedules a refresh.

`/litigation-legal:portfolio-status` does report upcoming deadlines, but that is one of three things in its rollup. It also shows the risk distribution and identifies stale matters, and it does so across the active portfolio rather than for a single matter.